Kenji is writing a booking tool for an AI assistant. Halfway through a reservation, his code discovers that it needs the user to pick between two rooms. His workaround is to fail with a message and hope the person tries again with more detail.

Model Context Protocol (MCP) version `2026-07-28` has a proper path for this. When a server needs input from the client, such as elicitation (asking the user for information), it replies to the request with an `InputRequiredResult`, for example one containing `elicitation/create`. The exchange then runs in order:

1. The client has the host application ask the user.
2. The host passes the user's response back to the client.
3. The client resends the original request, now with the input.
4. The server returns its response.

Kenji's server should therefore expect the same booking request a second time, carrying the room choice.